`pluginTrustMessage` was added to Claude Code's managed settings in version 2.1.69 (March 5, 2026). It appended organization-specific context to the plugin trust warning that users saw before installing a plugin. A second plugin control came in the same release: `pathPattern`, added to `strictKnownMarketplaces`. It matched file or directory marketplace sources by regular expression and worked alongside `hostPattern` restrictions.